A project in Claude Cowork can be created from a working folder, the local folder that Claude reads inputs from and writes results to. For someone who writes a metrics narrative every week, the project keeps metric definitions, instructions, and memory attached. The step is recommended when the narrative, an account of what moved in a product metric and why, is a weekly job.